**Migration plan: moving a preserved-thinking agent from the Claude API to Google Cloud Vertex AI**

The agent replays `thinking` blocks, which stay valid only while the conversation before them is unchanged. On the Claude API it relies on two betas that provide append-only forms, meaning changes made without invalidating the thinking it keeps. Each needs its own review before the move.

**Step 1: compaction.** On-demand compaction (beta `compact-2026-09-04`) keeps thinking valid in the turns retained after a summary. Vertex AI is among its platforms, together with the Claude API, Claude Platform on AWS, Microsoft Foundry and Claude in Amazon Bedrock (`bedrock-mantle`). Model support varies by platform, so look up the model in the Availability section of `https://platform.claude.com/docs/en/build-with-claude/compaction-thinking-blocks`. Do not substitute the Models API for this lookup. Its `capabilities.compaction`, read with the beta header, reports on-demand compaction itself and says nothing about the thinking-preserving form.

**Step 2: tools added mid-session.** The agent defines tools inside messages under beta `inline-tools-2026-09-15`. That beta is documented for the Claude API, Claude Platform on AWS, Claude Models on Google Cloud (Anthropic managed) and Microsoft Foundry. Vertex AI is a separate offering from the Anthropic-managed Google Cloud one and is not on that list. For Vertex AI, as for Claude in Amazon Bedrock, the documented mechanism is by-reference tool changes under beta `mid-conversation-tool-changes-2026-07-01`. Because that beta is also documented on the four inline-tools platforms, the rewrite can be built on the Claude API before the move.

**Step 3: whatever is left.** If the model is not listed for the compaction form on Vertex AI, or a tool change still depends on an inline definition, that history shape has no append-only form there. Measure the effect and decide whether to accept it, and freeze and replay what was already sent.